**Transcripts and Safety Case files are unsealed**

Transcripts and Safety Case files stored in an Enterprise Frontier Safeguards (EFS, beta) customer-owned bucket on Google Cloud Storage aren't sealed. Whoever downloads one can read it. Downloading takes only the Viewer role on the Google Cloud project, which reaches objects in every bucket of that project. People with the Editor or Owner role can go further and change or delete objects. Put more than one Anthropic organization in a single project only if you accept this access.